Marco maintains an assistant for a phone repair chain. The main agent used to pass customers over to a diagnostics specialist, and he is replacing that handoff with a tool call. He is stuck on what to call the tool and what it should hand back.

Step 4 of the skill in Anthropic's single-agent-loop-kit repository says to name the tool for what it does: `diagnose_device`, not `call_diagnostics_agent`. It also needs a description of when to use it. Marco fills in `templates/tool_spec.md` for the tool first.

The tool runs the subagent in a fresh context with one brief and returns when the subagent is done. Its "Returns" entry is the one exception to that template: the tool hands back the kit's shared subagent response shape, a conclusion with its evidence, rather than raw data.